**Q: Configs are written and certificates are set up. What's the actual command to launch the Claude Enterprise MCP tunnel on my Linux VM with Docker Compose?**

There is one step before the launch. Store the tunnel's connect token, which the tunnel client presents to Anthropic, in the file `data/connect-token` inside your deployment directory. Confirm that the file's listing shows the current time and a size above zero.

After that, start the stack from the same deployment directory:

```bash
docker compose up -d
```

Keep that order: the token file goes in first, and the `up` command follows. Both steps use the deployment directory, the one that holds `docker-compose.yaml`, `config/` and `data/`.